A reviewer at a small antibody lab is handed a ranked list of designed binders. He asks whether the screen can tell a true binder from a well-folded protein that binds something else, and which public molecules were used to test that.

The Binder Gauntlet sample in Anthropic's life-sciences repository downloads four PDB entries into `controls/` as sources for its PD-L1 reference panel:

- 1BRS: barnase–barstar.
- 6DG6: Neoleukin-2/15, a published de novo miniprotein that binds an unrelated human cytokine receptor.
- 3MZW: an affibody bound to an unrelated human receptor.
- 5GRJ: PD-L1 with the Fv of a second approved antibody.

Barstar is the folded, unrelated negative, Neoleukin-2/15 and the affibody are format-matched negatives, and the antibody Fv is a positive. They feed the gauntlet's controls (Part A3) and Part 3 of `rubric.md`, and they pass through exactly the screen used for the designs.